**Q: We haven't hooked up any analytics tool yet. Can I still use the metrics-review skill from Anthropic's Product Management plugin, or is it useless without one?**

You can still use it. With no analytics tool connected, the skill tells Claude to ask you for the metrics and their values, which you can paste as a table, share as a screenshot or simply describe. Claude is also told to request comparison data (previous period, targets) and context on recent changes such as launches, incidents or seasonality.

If you later connect a tool that fills the `~~product analytics` placeholder, the skill's stand-in name for a product analytics tool, the instructions change. Claude is then told to pull key product metrics for the period, comparison data (previous period, same period last year, targets) and segment breakdowns if they are available.